**We haven't turned on a customer-managed key, so why does adding a repository to our Claude Tag Bundle return `cmek_not_ruled_out`?**

Active use of a key isn't required for that error. The Claude Tag API (beta, Claude Enterprise organizations only) returns `400` with `cmek_not_ruled_out` on a request that adds to a Bundle if your organization is approved for a customer-managed encryption key (CMEK), or if its setup is one in which Anthropic cannot rule out such a key.

In this situation, requests that only remove are allowed. Take care with them, since you might be unable to add the removed item back. Ask your Anthropic account team what your organization is able to change.